**Continuing a claude.ai cloud session in VS Code**

A conversation started as a cloud session on claude.ai can be picked up locally in VS Code, provided you signed in to the Claude Code extension with a claude.ai subscription. What you get is a downloaded copy of the history, so later changes never flow back to claude.ai. To resume one, open Session history or the sessions list, switch to the tab named **Cloud**, and pick the session. On versions earlier than v2.1.333, look for a tab named **Web** instead.